**How do I get a Claude Code session to listen for notifications from an MCP server I installed as a plugin?**

Start Claude Code with the `--channels` flag, which is in research preview. It names the MCP servers whose channel notifications Claude should listen for during that session. Each entry takes the form `plugin:<name>@<marketplace>`, and you separate multiple entries with spaces, not commas:

```bash
claude --channels plugin:my-notifier@my-marketplace
```

Check how you're signed in before trying it. The flag requires Anthropic authentication, either through claude.ai or with a Console API key. In the example, `my-notifier` is the plugin name and `my-marketplace` is the marketplace, so substitute your own values for both.